The owner of a job shop once sent out a batch of quotes that made no money, because someone had typed selling prices into a field meant for costs. The onboarding skill in Claude for Manufacturing guards against this by telling Claude to check that a cost is really a cost. When a cost field matches the latest sales order price on every item, it holds a price, and a quote built from it would have zero margin. Claude is to point this out and leave the field out as a cost basis. The plugin's example entry reads:

```markdown
`cost` (equals sell price on all 10 parts: not a cost basis)
```

A field that is blank on every item gets recorded as empty rather than missing.